The query parameter `event` makes the Claude Console's session viewer open a Claude Managed Agents (beta) session at one specific event. Take the session's URL in the Console and append the following, replacing `{event_id}` with the ID of the event that you want to see:

```
?event={event_id}
```

Viewing the result requires Developer or Admin access, as the session viewer does in general.